**Q: I run a small Big Cartel shop and people visit but don't buy much. Is there something in the Claude marketplace built for that?**

Yes. BigCartel Sales & CRO Skills - Automations.app is a plugin in the Claude marketplace on claude.com, and CRO in its name stands for conversion rate optimization. According to its listing, the plugin audits a Big Cartel shop URL and turns weak traffic, carts or sales into focused conversion tests. It includes 10 skills, among them `audit-big-cartel-store` and `audit-big-cartel-cart-and-checkout`, along with optional setup guidance for Poptin. The marketplace page has an "Add to Claude" button for adding it.